**Adding a repository to Code Review: required access**

Adding a repository to Code Review, the Claude Code feature that reviews GitHub pull requests, requires write access to that repository. The access has to belong to the GitHub account that is connected to Claude. The requirement applies to each repository individually, so an admin who selects several repositories in the **Add a repository** dialog needs write access to every one of them from that connected account.